`2026-10-21` is a Claude API version with a model limit on Amazon Bedrock: there, only Claude 4.7 and later models support it. Bedrock calls to a model numbered 4.6 or lower cannot use this version. Such a call becomes eligible for `2026-10-21` once it has been pointed at a Claude 4.7 or later model, so the model change has to come before the version change.